# Where Claude Code keeps a plugin's configuration answers

A Claude Code plugin can ask its user for values through a `userConfig` configuration dialog. The answers go to one of two places, depending on whether the option is sensitive.

Non-sensitive answers are saved in the `pluginConfigs` setting, keyed by plugin ID. Claude Code writes that key to the user settings file, `~/.claude/settings.json`, when the dialog is filled in, so editing it by hand is unnecessary. A saved answer looks like this, where `api_endpoint` is an option of the `deployer` plugin from the `acme-tools` marketplace:

```json
{
  "pluginConfigs": {
    "deployer@acme-tools": {
      "options": {
        "api_endpoint": "https://api.example.com"
      }
    }
  }
}
```

The outer object maps each plugin ID to its own object. Inside it, the `options` field maps every option name to a value, and that value can be a string, a number, a Boolean, or an array of strings. A plugin's object may also carry an optional `mcpServers` field, which holds per-server user configuration values in the same shape.

Sensitive options never go into `pluginConfigs`. On macOS, Claude Code puts them in the Keychain, and if the Keychain rejects the write it falls back to `~/.claude/.credentials.json`. On platforms that have no supported keychain, `~/.claude/.credentials.json` is where they are stored. Someone who opens `settings.json` after completing the `deployer` dialog will therefore find the endpoint URL under `options`, while any option that is sensitive will be absent from the file.